# Questions and answers: do I need to sign in to the Claude apps gateway again?

These answers are for Claude Code users whose organization requires sign-in through a Claude apps gateway.

**I'm logged in to claude.ai. Why do requests fail with `Not signed in to the Cloud gateway — run /login.`?**
Your machine's managed settings set `forceLoginMethod: "gateway"` or `forceLoginGatewayUrl`, and a leftover claude.ai login isn't a gateway sign-in. Run `/login` and complete the gateway flow.

**Claude Code exits with `Administrator policy requires a Cloud gateway sign-in on this machine`. What do I clear?**
Remove whichever credential is present: an `ANTHROPIC_API_KEY` or `ANTHROPIC_AUTH_TOKEN` variable, an `apiKeyHelper` entry in your settings, or an API key saved from an earlier Claude Console login.

```bash
unset ANTHROPIC_API_KEY ANTHROPIC_AUTH_TOKEN
claude auth logout   # removes a saved Console key
```

Delete the `apiKeyHelper` entry from your settings as well if you have one. A session that selects a cloud provider through `CLAUDE_CODE_USE_*` then needs no sign-in; otherwise start `claude` and use `/login`.

**I saw `Claude Code may not be enabled for your organization`. Was I signed out?**
No. After a 403 on the managed settings load you stay signed in. The gateway's own settings route never returns 403, so it came from the gateway's `access_control` IP checks, logged as `access.denied` with a reason, or from a proxy or WAF in front. Once an administrator fixes the lists or the front end, start `claude` again.

**What happens after `couldn't load your organization's managed settings`?**
Claude Code states the reason, restarts in place and picks the conversation back up. When restarting isn't possible, as in a background session, it ends the session but retains your sign-in.